The credential check in the Claude API's web fetch tool refuses any URL that appears to carry a secret such as an API key or a password, returning `url_not_allowed`. There is one exception: the credential also appears in the system prompt or in the text of a user message. Its presence in a tool result alone is not enough. Putting the URL into a user message makes it fetchable.